**Q: How do I get a daily morning summary from Claude Tag? I'm not sure which channels it should cover.**

Set up a morning brief as a routine (scheduled work) in a direct message with Claude. Open the DM and say hello, following the prompt if Claude asks you to connect your Claude account. Then name the channels where your work happens and the people whose messages matter most, or have Claude propose a list:

```
@Claude search the workspace and tell me what you find about me, my work and my priorities, then propose the channels you should watch for me.
```

Finally, request the brief in one message that says when, what to watch, and what to bring back. Setup takes about 10 minutes, and the brief posts to you alone.